**I thought every tool call in Cowork's Automatically approve mode logs a classifier verdict, with the classifier named as the decision source. My data shows neither. What's going on?**

Both assumptions need adjusting. **Automatically approve** is how Cowork shows Auto mode. In Cowork's OpenTelemetry export (Team and Enterprise plans), a `tool_decision` event has `classifier_verdict` in two situations: when the Auto mode classifier decides the call, or when Cowork denies the call because the classifier gives no verdict. Some Auto mode calls have no `classifier_verdict`.

There's also no classifier value for `source`. An event with `classifier_verdict` reports `source` as `"config"`, so filter on the presence of `classifier_verdict` instead. Check versions too: Claude Desktop 3.1623.0 and later send the attribute.